An administrator who wants scheduled tasks in Claude Desktop on 3P to ask again about an MCP tool after a while, say a month, can put a time limit on standing approvals. A limit of `30` turns the option into **Allow for 30 days**, and the task prompts anew once 30 days have passed since the user's choice. Limits run from `1` to `3650` whole days and should comfortably exceed the gap between runs. The key is `mcpScheduledTaskApprovalLifetimeDays`. Devices need Claude Desktop 2.7032.0 or later first, so the key goes in only after they have updated.